Engineers who set up a code review Skill in Claude Code will not find it available to an application that calls the Claude API, and it will be missing from claude.ai as well. To offer it in all three places, they upload and manage it three times and build their own process for carrying updates to every copy. The reason is a cross-surface limit of Agent Skills: custom Skills do not sync between surfaces in any direction.